**`agent_toolset_20260401` and its self-hosted counterpart**

`agent_toolset_20260401` is how built-in tools reach a Claude Managed Agents (beta) session in a `cloud` environment. In a `self_hosted` environment, where tool execution happens in your container, your worker supplies the built-in tools. They come from the default set of the SDK's `EnvironmentWorker`, from `beta_agent_toolset(env)`, or from the fixed set of the `ant` CLI.